The unauthenticated-request 404 of the Claude Compliance API matches the 404 for a nonexistent path in three respects: the status is 404, the type is `not_found_error`, and the message is `Not found`. No resource ID influences it, so swapping the ID in the URL changes nothing. Endpoints that list resources, `GET /v1/compliance/activities` among them, send the same body. The organization settings and Security posture endpoints differ: they answer a request without an accepted credential with 401 `authentication_error`.